In a contract dispute, everything depends on whether a plant manager knew of a defect before signing. The attorney questioning him worries that a loose question will give him room to escape.

The `/deposition-prep` skill, in the litigation-legal plugin of Anthropic's claude-for-legal GitHub repository, calls the fact a case turns on the pivot fact, and its outline template ends the numbered sections with a sequence aimed at it:

```markdown
## V. [Pivot fact sequence]

**Goal:** [The thing the case turns on]

[This is the tightest section. Every question is a yes/no. Every question establishes one fact. Build the box.]
```

The template makes each question yes/no and limits it to one fact. The skill's topic-building step adds a condition: question form follows witness posture, with tight closed leading questions for an adverse witness, controlled open questions for a friendly one, and a mix for a neutral one.